**Are there customers I shouldn't offer Linked billing to at all?**

*Apart from how they pay Anthropic, is there a reason to hide the option from someone?*

Yes. Keep Linked billing, the Claude Platform OAuth beta in which customers pay for your product's Claude usage through their own Claude organization, away from any customer that needs HIPAA, FERPA, or customer-managed encryption key coverage for that usage.

The charge goes to the customer, but each Claude API request still runs in your organization. It follows your data retention and your encryption keys. The customer's business associate agreement (BAA) and customer-managed encryption keys (CMEK) don't extend to these requests.